**How to write the front half of an ELA lesson plan in the skill's format**

English language arts (ELA) plans from `k12-lesson-plan-creation`, a skill in Anthropic's `anthropics/k12-teacher-skills` repository, share one five-section structure in all grade bands: At a glance, Learning goal, Vocabulary & anticipated challenges, Lesson sequence, and If you adapt this lesson. These steps cover the first three.

**Step 1: Fill in "At a glance".** Quote the standard word for word in a `special` callout. This is the one verbatim quote in the plan; everywhere else a standard appears as its code plus a short gist. Add a one-line lesson arc that names the phases with their minutes. Give the anchor text by title, genre and Lexile if known, or mark it with the [suggested] flag. List the materials and name each item plainly, as in "Picture cards, 18".

**Step 2: Write the "Learning goal".** Begin with the Big Idea, a single sentence stating an enduring understanding tied to the text and unit. Follow it with SWBAT (students will be able to) bullets that name specific sub-skills, drawn from the learning components in the Learning Commons Knowledge Graph. End with the Prerequisite: the prior standard's code, its gist, and one sentence on the prior knowledge assumed.

**Step 3: Prepare "Vocabulary & anticipated challenges".** Choose 2–3 Tier 2 target words and give each a definition and its text context. Then write 3 misconceptions specific to this text and task, taken from the Knowledge Graph or from training knowledge. Each has three parts: *What students do* / *Why it happens* / *Teacher move*.